**`scan_did_not_finish` compared with `scan_invalid_archive`**

Both values are `reason` codes on an `errored` content scan in Claude Platform's Plugins API, and their remedies are opposite. `scan_did_not_finish` means that the scan did not finish or that its result is no longer available, and the remedy is a new scan. `scan_invalid_archive` means that the scan refused or could not process the plugin version's archive, so it never checked what the files say. Running that scan again does not help; the archive has to be fixed. A request that sends the `ce-plugins-2026-09-01` beta sees both names with hyphens.